**`mcpFileUploadsEnabled`, `mcpFileDownloadsEnabled`, `mcpFileMentionsEnabled` and `mcpAppWidgetsEnabled`**

These managed-configuration keys belong to the Connectors category of Claude Desktop on 3P, the third-party deployment of the desktop app. `mcpFileUploadsEnabled` allows file uploads to managed MCP (Model Context Protocol) servers, and `mcpFileDownloadsEnabled` allows file downloads from them. `mcpFileMentionsEnabled` appears as "Let members add files with @". `mcpAppWidgetsEnabled` appears as "Interactive content". All four have the Admin Console badge and therefore also work with that kind of deployment.